IDC Quanta in Claude is illustrated in Anthropic's article on IDC Research (IDC) with a vendor shortlist and a budget comparison. In the first, a CIO evaluating procurement software asks which vendors fit best, and Claude returns the top three as an Excel scorecard, based on IDC's procurement database and MarketScape research. In the second, a CFO uploads next year's IT budget, and Claude shows where it differs from IDC's forecast and by how much, while the data stays private to the customer.